**Need a try/catch template for `client.messages.create`, Claude API, TypeScript.**

This version uses the typed exception classes from `@anthropic-ai/sdk`:

```typescript
import Anthropic from "@anthropic-ai/sdk";

const client = new Anthropic();

try {
  const response = await client.messages.create({
    model: "claude-opus-5-6",
    max_tokens: 16000,
    messages: [{ role: "user", content: "What is the capital of France?" }],
  });
} catch (error) {
  if (error instanceof Anthropic.BadRequestError) {
    console.error("Bad request:", error.message);
  } else if (error instanceof Anthropic.AuthenticationError) {
    console.error("Invalid API key");
  } else if (error instanceof Anthropic.RateLimitError) {
    console.error("Rate limited - retry later");
  } else if (error instanceof Anthropic.APIError) {
    console.error(`API error ${error.status}:`, error.message);
  }
}
```

Three specific cases come first: bad requests, authentication failures and rate limits. `Anthropic.APIError` sits last because the other classes extend it, and its branch logs the typed `status` field together with the message. No branch compares message text to decide what went wrong.